# Automatic `/compact` runs in Code after a failed compaction

`/compact` is run by the session itself, up to two times, in the Code tab of Claude Desktop on third-party (3P) before the `Your context window is full` card appears. If one of those runs succeeds, Claude continues and the user does nothing. Even when the card does appear, the conversation isn't lost. Once the cause is fixed, the user's next message in the same session retries compaction, the summarizing step that shortens the conversation.